A student named Felix has written a PHP script that asks Claude for a chemistry quiz question. The script runs to the end and prints nothing. He did store the result of the call in a variable, but he doesn't know where in it the answer is.

Felix is using the Anthropic SDK for PHP, where `$client->messages->create()` returns a message object. Claude's reply is in that object's `content` property, and `var_dump` displays it:

```php
use Anthropic\Messages\Model;

$message = $client->messages->create(
  maxTokens: 1024,
  messages: [['role' => 'user', 'content' => 'Write one quiz question about noble gases.']],
  model: Model::CLAUDE_OPUS_5_6,
);

var_dump($message->content);
```

In this code `$client` is his `Anthropic\Client`. The request's `content` is an array key holding what Felix asks, whereas the reply's `content` is an object property reached with `->`.